Approval from the terminal's **Recently blocked** tab in `/permissions` requires that the row display the blocked action's whole command or input. When Claude Code can't show all of it, the action that auto mode stopped has to be cleared another way: say in your next message that you intended it, after which Claude may make another attempt. You can recognize the case by the row's text, `This row can't be approved here`.